Arjun maintains an internal script that calls his company's Claude organization every night with a key issued a year ago. On learning that the company's seats are about to be converted, he opens a ticket to generate a fresh key and schedules an afternoon to rework the script.

He can close that ticket. The script uses the Compliance API on Claude Enterprise, and Anthropic's migration from Standard and Premium seats to the single Claude Enterprise seat does not break it. Compliance API access continues, and all existing API keys keep functioning. The reason is that the Compliance API makes no reference to seat types, so changing the seat labels gives it nothing to react to.

The organization ID and UUID also stay the same through the migration. Arjun leaves his key and his script as they are.